**Finding the Create Dev box item in Claude Desktop**

Users who open Claude Desktop's environment selector and look under **SSH** or **Other machines** may see an item such as **Create Dev box**, which makes a remote machine and connects to it. If it's missing, check whether local sessions are turned off, which hides it, and whether the version and account meet what the settings reference requires. The item comes from an `sshHostCommands` entry whose name is `Dev box`.